Before meeting her mentor, a UX researcher wants two things in hand: an account of what she repeatedly does well or struggles with, and a reminder of the growth targets she and her group have set.

These sit in two separate scopes of the Find Your Great connector on the Claude marketplace. A scope is a category of the Find Your Great work record that a user chooses to let Claude read on the consent screen. The Patterns scope covers recurring strengths, growth areas and reputational traits, together with the dated moments that evidence them. The Plans & Goals scope covers team goals, development plans and personal narratives. Since her first need falls under Patterns and her second under Plans & Goals, the researcher grants both. Claude's access to each is read-only.